A game studio's playtest-feedback agent has piled up contradictory notes, and the team wants to look over a cleaned-up version before trusting it. A dream in Claude Managed Agents (research preview) fits this review step: it reads the existing memory store and past session transcripts, then writes a separate store.

When `status` is `completed`, the `memory_store` entry in `outputs` points to a fully populated store. It is an ordinary memory store in the workspace, so the team can read it through the Memory Stores API or in the Claude Console.

Two choices follow. If the notes look good, the team attaches the store to future sessions as a `memory_store` resource, either replacing the input store or sitting alongside it. If the result disappoints, they discard the output store by deleting or archiving it.